`Targets.New` in the Anthropic Go SDK creates a target on a Claude Tag bundle by sending POST to `/v1/organizations/claude_tag/bundles/{bundle_id}/targets`. The beta method is called with a context, a `bundleID` string and params of type `anthropic.BetaOrganizationClaudeTagBundleTargetNewParams`. What comes back is a union type, `*anthropic.BetaClaudeTagBundleTargetUnion`, paired with the usual Go error value.

```go
client.Beta.Organization.ClaudeTag.Bundles.Targets.New(ctx context.Context, bundleID string, params anthropic.BetaOrganizationClaudeTagBundleTargetNewParams) (*anthropic.BetaClaudeTagBundleTargetUnion, error)
```